**`credential_reach_expansion` finding**

`credential_reach_expansion` is one of the four findings of the NVIDIA OpenShell prover, the gateway's check on proposed policy changes. It means a proposal grants a binary credentialed reach to a (host, port) that the binary could not reach before. The OpenShell v0.1.2 policy advisor guide treats new authenticated reach as a stated intent change, so the reviewer confirms whether the binary should be able to authenticate to that host at all.